# Placeholders and categories in the productivity plugin

The productivity plugin in Anthropic's `anthropics/knowledge-work-plugins` GitHub repository gives Claude task management, workplace memory and a visual dashboard. It is designed primarily for Cowork, Anthropic's agentic desktop application, and also works in Claude Code. Its CONNECTORS.md file explains how the plugin refers to outside tools.

According to that file, plugins are tool-agnostic. A workflow is described in terms of a category of tool, such as chat, project tracker or knowledge base, and not in terms of a specific product. The mechanism is a placeholder written as `~~category`, which stands for whatever tool the user connects in that category. When a plugin file says `~~project tracker`, the tool meant might be Asana, Linear, Jira or any other project tracker that has an MCP server, the server through which a tool is connected.

Six categories are used by the productivity plugin, and each has its own placeholder:

- chat: `~~chat`
- email: `~~email`
- calendar: `~~calendar`
- knowledge base: `~~knowledge base`
- project tracker: `~~project tracker`
- office suite: `~~office suite`

Three of the placeholders contain a space, as in `~~knowledge base`, because they repeat the two-word category name.

Specific products enter through a separate file. The plugin's `.mcp.json` pre-configures particular MCP servers, so named tools are attached to the categories. That configuration does not close the list: any MCP server in the same category works. The workflow text names the category through its placeholder, and the connected server decides which product fills it.